# Two ways a Managed Agents session begins in a Terraform-managed setup

A team that builds its Claude Managed Agents configuration with the Anthropic Terraform provider (`anthropics/anthropic`) won't find a resource block for sessions. Sessions are outside what the provider manages, which leaves two routes.

| | From Terraform outputs | Scheduled deployment |
|---|---|---|
| Fits when | Your code decides when a session starts | Sessions should start on a schedule |
| What you set up | Outputs that carry the session's inputs | A scheduled deployment |

## Route one: outputs passed to the SDK

Consider a tool that starts a coding agent whenever a developer asks for one. The configuration outputs what a session needs, and the tool passes those values to the SDK method that creates a session. Two inputs are mandatory, the agent's `id` and the `environment_id`. Three more may be added: the agent's `version`, the `vault_ids`, and memory stores to mount, listed as `resources`.

Rather than reading five values separately, a configuration can render the full body at once. The `coding-agent` example, under `examples/managed-agents/` in the `anthropics/terraform-provider-anthropic` GitHub repository, does this with an output named `session_request`:

```bash
terraform output -raw session_request
```

That command prints a body ready for the SDK call.

## Route two: a scheduled deployment

Now consider the same agent running every night. For sessions that start on a schedule, a scheduled deployment is the option to use instead of starting sessions from Terraform outputs.